**An Enterprise Legal Management platform in the Claude marketplace**

Corporate legal teams and outside counsel are the two audiences named by one Enterprise Legal Management platform with a plugin listing in the Claude marketplace. According to its own description, the platform is intuitive and AI-powered, and it empowers both groups to unlock business growth. That platform is Brightflag, and these are claims it makes about itself on its listing page at claude.com/marketplace/plugins/brightflag.